A marketing team wants its competitor-digest agent to look only at the blog part of a rival's site. The developer enters `example.com/blog` for both web tools, and the request fails with a 400.

Claude Managed Agents treats paths differently for the two tools. Domain entries for `web_fetch` cannot carry a path. Entries for `web_search` may carry a path suffix such as `example.com/blog`, provided it has no spaces, `?`, `#`, or any of `$ , | ^ !`.

```json
{
  "type": "agent_toolset_20260401",
  "configs": [
    { "type": "web_search", "name": "web_search", "enabled": true, "allowed_domains": ["example.com/blog"] },
    { "type": "web_fetch", "name": "web_fetch", "enabled": true, "allowed_domains": ["example.com"] }
  ]
}
```

This configuration is accepted, but the search provider matches the suffix as a URL pattern. Plain hostnames are therefore preferable, and `example.com` on both tools is the better choice when the whole site is acceptable.